While drawing a data-flow map for a campsite-reservation platform, a developer puts one box around "all reusable Claude routines" and labels it with the company's encryption key. Some of those routines are delivered through a link to the company's booking system.

The box needs splitting. On Claude Enterprise with customer-managed encryption keys (CMEK), chat content is encrypted with the organization's own key, and that includes skills and plugins. Skills provided by connectors have an exception. If an owner turns on skills from connectors, Anthropic caches each connector's list of skills, and that cache is encrypted with Anthropic's key.

The cached list holds each skill's frontmatter, such as its name and description, plus the paths, sizes, and hashes of its files. The developer draws a second box for it. Saved skill approvals, the other exception for connector skills, belong in that box too.